**Q: I already chat with Claude daily about my analyses. What would working "agentically" add?**

The Claude Academy course AI Fluency for Scientists (beta) draws the line this way: in a chat you direct every step, so the AI saves you time only while you are there. Working agentically means handing over a whole workflow and then testing whether you can trust the result. The course's "Learn to work agentically" part teaches both the handoff and the trust check. You come out of it with two things: a tested skill that does part of your work the way you would, and an agent that reports on your field every week.